**Q: skill-creator description tuning: how many test prompts, and what format?**

Twenty. The first step of description optimization in the skill-creator skill, from Anthropic's claude-plugins-official repository, is to write 20 trigger eval queries, which are sample user prompts used to check whether Claude invokes a skill. Of these, 8-10 should trigger the skill and 8-10 should not. They are saved as a JSON array in which each object has a `query` string holding the prompt and a `should_trigger` boolean giving the expected outcome:

```json
[
  {"query": "the user prompt", "should_trigger": true},
  {"query": "another prompt", "should_trigger": false}
]
```